Which thinking example on Claude Platform fits a project depends on the need. Thinking is the work Claude does before it gives an answer, and Anthropic offers a pair of examples for it. If the goal is to put a running summary of that work on screen ahead of the reply, the match is "Streaming thinking summaries". If the goal is an agent that calls tools, reasons between those calls and retains its reasoning across turns, the match is "Build an agent that thinks across tool calls", which uses a small inventory agent.